**Am I right that the bot-user item on the Claude Code GitHub Action roadmap was about letting automated accounts call Claude, not only people?**

Yes, that was its aim. The item is titled "Support triggering @claude from bot users", and its description reads "Allow automation and bot accounts to invoke Claude". Mentioning @claude is one of the ways the Claude Code GitHub Action gets activated on a GitHub pull request or issue, and this item was meant to extend that trigger to bots and automation. In ROADMAP.md, the beta-era roadmap to `v1.0` in anthropics/claude-code-action, the item is struck through, as is the one about seeing GitHub Action CI results.